XML tags around each part of Claude's ticket classification response make the parts individually extractable with regular expressions. When the summary sits in `<summary>` tags, an application can capture it without touching the intent label, and a matching pattern on `<intent>` tags captures the label. In Python, with `summary_and_intent` holding the response text from the Claude API:

```python
import re

summary_match = re.search(
    r"<summary>(.*?)</summary>", summary_and_intent, re.DOTALL
)
summary = summary_match.group(1).strip() if summary_match else ""
```

Each value can then be acted on alone, for example by letting the intent decide who receives the ticket.